Two lines appended to the end of a deployed settings file seemed to do nothing, and the help-desk technician saw no error anywhere. In the Claude Science desktop app's config.toml, position matters. Below a line in square brackets, Claude Science ignores `disable_telemetry` and `data_dir` and shows no message. Both belong at the top of the file, above the first bracketed line:

```toml
disable_telemetry = true
data_dir = "<path>"

[update]
auto_update = false
```

The fix has a side effect. Moving a `data_dir` line up from below a bracketed line doesn't move work already on the computer, so members can stop seeing that work in Claude Science.

All of this concerns the standalone app, which has closed now that Claude Science is in Claude. Access ended December 16, 2026, and January 8, 2027 for Enterprise.